A marketing manager at a furniture retailer runs ads on Realize and wishes she could type questions about her campaigns in plain English, get performance numbers back, and make changes in the same conversation. The Realize Plugin, listed in the Claude plugin marketplace on claude.com, is built for this. According to its listing, it lets users query Realize campaigns, pull performance reports, and create or update campaigns, ad items and conversion rules through natural language. The plugin is powered by the Realize remote MCP, which is the connection that carries those requests to Realize. To get it, she opens the Realize Plugin's page at https://claude.com/marketplace/plugins/realize-plugin and selects "Add to Claude." The same plugin then covers both reading data, such as reports, and writing changes, such as a new conversion rule.